A platform engineer repeats the same ground rules at the top of every message he sends his code-review agent, and he wants them stated once while keeping Claude Code's standard instructions. In the Python Claude Agent SDK, `ClaudeAgentOptions` can select the Claude Code preset system prompt and add custom text through `append`:

```python
options = ClaudeAgentOptions(
    model="claude-opus-4-7",
    system_prompt={"type": "preset", "preset": "claude_code", "append": ENGAGEMENT_CONTEXT},
)
```

The Claude Cookbook vulnerability detection agent (April 22, 2026) uses this shape for `ENGAGEMENT_CONTEXT`, a string that records the scope of the assessment: authorized by the code owner, an isolated read-only sandbox, and findings headed for responsible disclosure. Each agent in that pipeline receives the block, so all steps share the same documented ground rules. The engineer puts his own text in `append`; if he reuses the engagement block on a real target, those three claims must stay true.